Zocdoc's page in the Claude marketplace closes its description with a patient count. It invites readers to "Join more than 20 million patients who trust Zocdoc to find and book care." The number is the listing's own claim, made for a plugin that lets people look up in-network doctors and book appointments right from Claude.